Earlier reasoning is useful to Claude on a later turn only if the model can use the thinking block you return. For a model that runs the prefix check, such as Claude Opus 5.5, that depends on what the block is tied to: the `system` prompt, `tools` and messages before it; the model, since a model reads only some other models' blocks; and the account, for blocks from some models. The Claude Platform feature that makes this determination is called preserved thinking.